Priya maintains a Claude Code plugin that helps her team write commit messages. Before each release she pastes the same eight requests into a session, skims the answers and decides by feel whether things still work. She wants that routine turned into a score.

The `claude plugin eval` shell command, in Claude Code v2.1.269 or later, runs a plugin against a suite of test cases and scores the results. Each case pairs a realistic prompt with one or more graders. A grader is a pass/fail check on what Claude produced: a regex over the reply, whether a particular tool was called, or a rubric that a second model judges the reply against.

From the plugin root, she runs:

```bash
claude plugin eval .
```

Each eval run and judge grader is a real model call that counts against her plan's usage or API bill.